# Three profile edits in employment-legal, compared by their effects

The `customize` skill of the `employment-legal` plugin, published in Anthropic's anthropics/claude-for-legal repository, changes single settings in a user's employment practice profile. It includes three sample edits that illustrate how far different changes reach.

| Edit | Group changed | Effect described in the skill's example |
|---|---|---|
| Add Washington | Jurisdictional footprint | `/wage-hour-qa` and `/termination-review` apply WA rules; `/handbook-updates` prompts for a WA supplement; `/hiring-review` flags non-compete attempts in WA |
| Severance from 2 weeks/year to 4 weeks/year | Termination review | `/termination-review` uses the new baseline in severance calculations |
| Middle to conservative | Risk posture | More terminations flagged for escalation, more protective release language recommended, stricter handling of restrictive covenants |

The severance edit names only one command. The severance framework sits in the termination review settings, next to release language, per-state final pay timing rules and high-risk flags.

Four commands are named in the Washington edit. The example gives its reason for the `/hiring-review` flag in one word, calling WA non-competes "unenforceable".

The risk posture example names no command. It describes shifts in treatment, and two of them concern subjects that also have entries elsewhere in the profile. Release language is a termination review setting, while the restrictive covenants posture belongs to the hiring review settings, which also hold the offer letter template, the background check vendor and the standard at-will language.